**Q: I know I can archive a whole Managed Agents session. I believe a single thread inside it can be archived too, through its own endpoint. True?**

True. In the Claude Managed Agents beta Sessions API, Archive Session Thread is a `POST` to the thread's path with `/archive` on the end. It sits beside two `GET` endpoints, one that lists a session's threads and one that gets a single thread:

```
GET  /v1/sessions/{session_id}/threads
GET  /v1/sessions/{session_id}/threads/{thread_id}
POST /v1/sessions/{session_id}/threads/{thread_id}/archive
```

Listing needs only the session ID. Getting or archiving a thread takes both the session ID and the thread ID. Archiving the session itself is a different call, `POST /v1/sessions/{session_id}/archive`.